**Q: Can I get a skill or an MCP server to put a panel with buttons next to the Claude Code transcript? Or maybe a hook in settings.json?**

None of those three can draw in the interface. A skill is a `SKILL.md` file of instructions that Claude reads, an MCP server is an external process or service that gives Claude tools, and a settings hook is a shell command, HTTP request, or prompt run on a lifecycle event. All of them work from outside Claude Code.

What you need is a mod: JavaScript or TypeScript functions in a plugin that Claude Code calls in its own process. Of the four options, only a mod can draw. It can add a pane beside the transcript or a band above the prompt, with tabs, buttons, and text fields.